No burst of catch-up sessions follows the end of a pause. Claude Managed Agents (beta) drops any cron triggers that a scheduled deployment missed while it was paused, and the first run afterward is simply the next occurrence that the schedule defines. Developers who count on every occurrence should keep in mind that the skipped ones never run. This is how unpausing works, which in the Python SDK is `client.beta.deployments.unpause(deployment.id)`.